`mcpTools`, `mcpMessages`, `mcpResourceToContent` and `mcpResourceToFile` are the client-side MCP helpers of the Anthropic TypeScript SDK, for code that runs its own Model Context Protocol (MCP) client. Install the Anthropic SDK and the MCP SDK together:

```bash
npm install @anthropic-ai/sdk @modelcontextprotocol/sdk
```

`mcpTools(tools, mcpClient)` converts MCP tools for `client.beta.messages.toolRunner()`. `mcpMessages(messages)` puts MCP prompt messages into Claude API message format. `mcpResourceToContent(resource)` yields a Claude API content block, and `mcpResourceToFile(resource)` yields a file object to upload.